**Empty `thinking` blocks must be replayed whole**

An empty `thinking` block is one that the Claude API returned with nothing in its `thinking` field. It still belongs in the replayed history, field included. Skipping the block can fail the preserved thinking chain check, which follows the sequence of thinking blocks, with `predecessor_missing` or `predecessor_reordered`. Keeping the block while leaving out its empty `thinking` field produces a 400 instead.